Judging whether an agent behaved well takes knowing what it was set up to do, not only what it did. For this reason, a self-hosted Claude Managed Agents server passes Claude Haiku 5.5 the agent's configuration (its instructions, allowed tools, and MCP servers, for example) along with the session transcript. Claude weighs the agent's actions against that setup, and the findings return to your server. This exchange takes place in every risk detection check.